**My connection dropped while attaching a Claude Tag Bundle, and I can't tell whether it went through. Will resending create a duplicate?**

Resending is fine. When a Bundle is already attached to a Slack channel or workspace, attaching it again in that same place returns the existing Bundle target. A Bundle is a named set of access for Claude, and a Bundle target is the record of one attachment, with an ID that starts with `btgt_`.

If your first request succeeded, the repeat of `client.beta.organization.claude_tag.bundles.targets.create()` in the Python SDK hands back that target, including the ID you need for detaching later. This is the behavior for channels and workspaces alike in the Claude Tag API, which is in beta and available only to Claude Enterprise organizations.